Finance has asked the team behind a grant-writing assistant to trim model spending without shrinking the size of the proposals it can read or write. The assistant uses Claude Opus 4.8, now a legacy model.

Claude Opus 5.6, the current Opus model, keeps both size limits and costs less:

| | Claude Opus 4.8 | Claude Opus 5.6 |
| :---- | :---- | :---- |
| Context window | 1M tokens | 1M tokens |
| Max output | 128K tokens | 128K tokens |
| Input / output per MTok | $5 / $25 | $4 / $20 |
| Reliable knowledge cutoff | Jan 2026 | Oct 2026 |
| Thinking | Adaptive | Adaptive (always on) |
| Default effort | `high` | `medium` |

The last two rows deserve testing. Adaptive thinking, in which the model decides how much to think, is always on in Claude Opus 5.6. Requests that never set the effort parameter on the Claude API move from `high` to `medium` after the switch.